**Q: I set `CODE_MODERNIZATION_TELEMETRY=false` rather than `0`. That still disables the Code Modernization plugin's usage counts, doesn't it?**

It does. For `CODE_MODERNIZATION_TELEMETRY`, anything but an explicit `1` or `on` counts as off, so `false` works as well as the documented `CODE_MODERNIZATION_TELEMETRY=0`. The Code Modernization plugin for Claude Code accepts any one of these ways to turn telemetry off:

- the plugin's **Usage counts** option
- `CODE_MODERNIZATION_TELEMETRY=0` in your environment
- Claude Code's own `DISABLE_TELEMETRY=1`
- Claude Code's `CLAUDE_CODE_DISABLE_NONESSENTIAL_TRAFFIC=1`

One is enough, and nothing is sent while any of them is set.